**Working with one workspace member in TypeScript: the user ID goes first**

When the task concerns a single user's membership in a workspace, the request targets `/v1/organizations/workspaces/{workspace_id}/members/{user_id}`. The workspace ID appears earlier in that path, yet the Anthropic TypeScript SDK puts the user ID in the first argument position. Reading the member (GET) or changing it (POST) gives a `BetaWorkspaceMember`; taking the user out of the workspace (DELETE) gives a `MemberRemoveResponse`. The beta methods are `retrieve`, `update` and `remove` under `client.beta.organization.workspaces.members`.

```ts
client.beta.organization.workspaces.members.retrieve(userID, { ...params }) // BetaWorkspaceMember
client.beta.organization.workspaces.members.update(userID, { ...params })   // BetaWorkspaceMember
client.beta.organization.workspaces.members.remove(userID, { ...params })   // MemberRemoveResponse
```